**Your cloud provider's audit log under Claude CMEK**

The audit log of your cloud provider records Anthropic's calls to a customer-managed encryption key (CMEK). On Claude Platform, those calls show up after the key has been attached to a workspace and has taken effect. With Azure Key Vault, the vault needs a diagnostic setting for the `AuditEvent` log category; without one, Anthropic's key operations leave no audit trail.